`allowed_domains` is the setting in Claude Managed Agents for listing the sites that the web tools `web_search` and `web_fetch` should use. When enabling either tool of `agent_toolset_20260401` for sites known in advance, put those sites in `allowed_domains`. If the environment's `networking` is `limited`, list the same sites in the environment's `allowed_hosts` too.